Claude in Chrome, Claude's browser extension, is on by default for Enterprise plans unless the organization has already disabled it. One exception applies: in organizations that have enabled HIPAA, the extension stays off. It remains that way until an Owner turns it on in Organization settings > Claude in Chrome (claude.ai/admin-settings/browser-extension).